Each entry in `enforcement_actions`, the array of open actions on a Claude Platform user profile, has six fields. `type` is `restriction` or `ban`, `id` starts with `enac_`, and `reason` says why Anthropic opened it. `action` is what the end customer can do to clear it and is always `null`. `opened_at` is the opening time, and `expires_at` is when it ends by itself, or `null` without an end date. The array is empty when nothing is open.

```json
{
  "type": "restriction",
  "id": "enac_011CZkZEq4TnWb7xLfRgPm2v",
  "reason": "fraud_or_abuse",
  "action": null,
  "opened_at": "2026-10-02T19:30:00Z",
  "expires_at": null
}
```